Several times a day, Farid, a site reliability engineer, runs the same long shell command from inside Claude Code. Retyping it in full each time is slow, and he tends to get one of the options wrong.

Claude Code 2.1.14 added history-based autocomplete in bash mode, the mode marked by `!`. The steps are short: the user types a partial command and presses Tab, and Claude Code completes it from the user's bash command history. Because the completion draws on that history, it suits commands that Farid has run before. In bash mode he types the first part of his familiar command, presses Tab, and gets the rest filled in from his earlier commands without typing the whole line again.